**Managed-only settings in Claude Code**

Managed-only settings are a handful of Claude Code settings keys that are read only from managed settings, the organization-controlled tier delivered as server-managed or endpoint-managed settings. They include permission and plugin controls. Placing one of these keys in a user settings file or a project settings file has no effect. They are the exception, since most Claude Code settings keys work in any scope. The Scope column of the All settings index identifies the full set.